**Q: Our team is on GitLab. Can Claude Code's `--worktree` flag take a merge request link, and what's the `!` in front of numbers in the agents list?**

Yes on the link. Claude Code 2.1.233, released August 14, 2026, added support for GitLab merge request URLs in two places: the `--worktree` flag and the `claude agents` view. You can give the flag a merge request's URL on that version or later.

The exclamation mark is how the `claude agents` view labels a merge request. MRs display as `!N`, where N is the merge request's number, so merge request 42 appears as `!42`. Check your version with `claude --version` if the URL isn't accepted.